Picture a build that has been open for several minutes under a `status: "running"` tool result, in a Claude Messages API conversation held on a message thread. That unfinished call gets no separate retention treatment. It falls under the thread's own retention along with everything else in the conversation, and message threads aren't eligible for zero data retention (ZDR). This is the thread exception to the data handling of async tools, which are otherwise ZDR eligible, apart from restrictions for Covered Models.